**We rearranged a couple of cells last week. If I update the drawing, the floor view won't pick up the change on its own, right?**

Right. The floor view in Claude for Manufacturing's daily-production-report skill, the schematic that places machine figures on the plant's floor plan, does not automatically re-read a changed drawing. A changed floor calls for a new setup turn, the attended step in which Claude reads the plan and proposes a layout. In that turn the `Layout version` value goes up by 1, and you confirm the layout again. Setup keeps its two-turn pattern: the first turn shows the proposed layout and asks, and the second saves it.